**Why a custom task state breaks in Claude Code**

A Model Context Protocol (MCP) server that reports its own state name for a long-running task loses that task in Claude Code. Sent during polling, in a `tasks/get` response, an unrecognized state makes Claude Code request cancellation and tell Claude the task failed. Sent in the initial `tools/call` answer, it fails the call with the `Unsupported result type` error. To have Claude Code continue polling, report `working`. The only other permitted values are `input_required`, `completed`, `failed`, and `cancelled`, and they all go in the required `status` field.